# Choosing a component for a Small Business plugin artifact

The artifact style guide of Anthropic's Small Business plugin supplies shared components for the HTML pages that its skills render. The kind of content decides which one fits.

**Is it the single figure that matters most?** Choose the stat tile. The number appears large in `.stat-figure`, which uses `--font-mono`, `--text-3xl` and `tabular-nums`. A label alone is not enough: the guide credits the plain-English context line with making the tile useful, because a bare number does not answer anything.

```html
<div class="stat-tile">
  <div class="stat-figure">USD 18,240</div>
  <div class="stat-label">Cash on hand</div>
  <p class="stat-context">About 11 weeks of runway at current burn.</p>
</div>
```

The `USD` here only illustrates shape; real pages show the business's own currency code.

**Is it a state, such as On track, Review or Overdue?** Choose the status pill. Despite the name, it looks like a rectangular stamp, with `border-radius: 3px`, uppercase letters and `letter-spacing: 0.04em`, set in the body font at `--text-xs` and weight 600. Its variants are `.status--good`, `.status--warn` and `.status--critical`, each placing a semantic color on that color's `-soft` tint. No other colors are permitted.

**Is it rows of records, such as customers with amounts and days overdue?** Choose the table. Use hairline dividers between rows and no heavy grid, mark numeric cells `class="num"` so that they align right in `--font-mono`, and wrap the whole in `.table-scroll`.

**Will the owner paste it somewhere else?** Choose the copy block, `.copy-block`, which suits an SEO fix, an email draft or a job post. Its button uses the Clipboard API and falls back to manual selection if the sandbox blocks that. Test the behavior before relying on it.